# Design note: Claude Approvals policies for a root and a billing directory

Our repository has `.claude/approvals.yml` at the root and will gain `services/billing/.claude/approvals.yml`. Three Claude Approvals behaviors shape the design.

## Patterns are relative

A `paths` pattern is a path from the directory that holds the `.claude` folder, so the billing file writes `api/**` for `services/billing/api/`. In that file, `*.md` would match only Markdown beside billing's `.claude` folder, and `**/*.md` is the form for any depth. A moved file counts at both its old and new paths.

## `nested` decides which root rules survive

The key takes three values, and a rule uses its file's value unless it sets one:

- `overwrite` is the file-level default.
- `inherit` keeps the rule in force under the policy files below.
- `bypass`, on a rule with a `verdict`, applies that rule in place of the lower files' rules and of the root file's `overwrite` rules.

We want one root rule to count alongside billing's own, so it inherits:

```yaml
  - purpose: "A change in a .claude folder takes two people."
    paths: ["**/.claude/**"]
    nested: inherit
    verdict: { claude: comments, seats: 2 }
```

## `mode` has to be enforcing

A file enforces unless it says otherwise. Top-level `mode: observe` shows what the rules would decide and applies to every rule in that file. A rule can also have a `mode` key, which defaults to the file's value. Only an enforced rule applies to or covers a file, so while the root file observes, the inherited rule above doesn't count under billing's enforcing policy file.